**What is left after IAM when Claude apps gateway uses Amazon Bedrock?**

With the gateway's IAM permissions in place, model access in commercial regions is already enabled by default on Bedrock. One account-level requirement still stands between Claude apps gateway and Claude models, and it needs doing only once, so skip it if someone in the account has already done it. Otherwise, go to the Model catalog in the Bedrock console, select an Anthropic model, and complete what appears; access is granted right after submission. That requirement is Anthropic's use case form.